**Q: I manage our open NCRs. If nobody has committed to a date or named an owner, I take it the claude-for-manufacturing Quality Register won't invent a name or mark the item late?**

That's right on both counts. In the quality register record, `owner` is the person named as owner in the run, and it is never guessed. A null owner reads *unassigned*. The `due_date` field is the next committed date for the nonconformance report (NCR): first the escape clock, which is the NCR's notification deadline, then a customer-stated due date for the 8D investigation report. A null due date reads *no due date* and is never shown as overdue. Both `ncr-writeup` and `root-cause-capa` can write these two fields.